Photos of a job site are "excellent for some things and worthless for others," says the discovery extraction reference of the proposal-builder skill in Anthropic's Small Business plugin. By its account, photos can establish equipment make and model from a nameplate, visible condition and age, access constraints, obvious obstructions, approximate layout, and what is already installed. They cannot establish dimensions without a reference object, what is behind or above anything, the condition of concealed components, code compliance, or capacity.